**I handle our AWS infrastructure. What do I need to provision so Enterprise Frontier Safeguards can keep data in our S3, and does Anthropic create any of it?**

You create all three pieces in your own cloud account: the Amazon S3 bucket, an encryption key, and roles. Each has a clear job in customer-owned storage for Enterprise Frontier Safeguards (EFS, in beta). The bucket holds the workspace's data, the key encrypts the bucket, and the roles are what give Anthropic access to it. Your account's logs record each time Anthropic assumes one of those roles, and you can remove Anthropic's access later.